Reliable code generation and tool execution, enterprise security and compliance, and performance and scalability were the three reasons one app-building company chose Claude on Google Cloud's Vertex AI. It made the choice after evaluating multiple AI models. The company, as Anthropic's customer story recounts, was Spring.new, whose platform lets business teams create custom applications through natural language prompts.